`max_uses` is a web fetch tool parameter on Claude Platform that caps the number of fetches within a single turn. Its coverage has two gaps. Managed Agents, where web fetch is on by default in the agent toolset, do not provide the parameter at all. And with Resumable Messages, which are in beta, a turn resumed with a resumption token can go past the `max_uses` value. The parameter is one of the options to consider when data exfiltration is a concern.